**What is Claude Opus 5.5 called on Amazon Bedrock?**

*I copied `claude-opus-5-5` from our Claude API config into our Bedrock config, assuming the name is identical everywhere. A teammate flagged it in review. Who's right?*

Your teammate is. Bedrock uses prefixed model IDs for Claude Opus 5.5, and there are two of them:

| Platform | Model ID |
| :-- | :-- |
| Amazon Bedrock | `anthropic.claude-opus-5-5` |
| Amazon Bedrock (bedrock-runtime) | `global.anthropic.claude-opus-5-5` |

Check whether you go through bedrock-runtime. If so, the ID begins with `global.anthropic.`, and otherwise it begins with `anthropic.`. The bare `claude-opus-5-5` that you copied belongs to the Claude API and several other platforms, including Claude Platform on AWS, which is a separate offering from Bedrock.